**Q: If I launch a Claude Code cloud session from my own terminal rather than the website, does it count as terminal use under the BAA? What about the phone app?**

It doesn't count. Claude Code cloud sessions are not covered under Anthropic's Business Associate Agreement (BAA), whichever way you start them: from Claude Code on the web, from Claude Desktop, or with this command:

```
claude --cloud
```

Claude Code in the Claude mobile app isn't covered either. The same goes for four beta features: Claude Code Review, Claude Code Security, Claude Code Computer Use and Claude Code Remote Control.